Nadia leads an operations team whose AI agent handles vendor onboarding. The agent has access to the right functions, but the multi-step procedure lives in a long text that colleagues paste into each conversation by hand. She would like the agent to find those directions through the same connection it already uses.

Skills over MCP addresses this. It is an extension to the Model Context Protocol (MCP), the open protocol linking LLM applications to external data and tools. The extension provides rich, structured instructions for agent workflows, which are discovered and consumed through MCP. Like every MCP extension, it is opt-in, and both client and server must explicitly support it. In specification version 2026-07-28, the client (the connector inside the LLM application) declares the capability on each request, while the server declares it in its `server/discover` result.